**Why Anthropic runs a program for founders**

Claude Startups is Anthropic's program for founders building companies on Claude. Anthropic explained its reasoning for the program on October 6, 2026, at two levels: the problems a founder faces, and Anthropic's own mission.

The founder's problems begin, in Anthropic's telling, with how easy building has become. When anyone can build quickly, it is harder to know what will set a product apart, and the difficulty grows because the models underneath the product keep improving. Founders must also cover the costs of getting started, and the right tools are hard to find and set up quickly. Anthropic argues that a close partnership helps here. Time with the people building the models, it says, can make a difference in learning where the models are heading, deciding where to differentiate, and working through these challenges early. One way members get time with Anthropic staff is through virtual office hours with Anthropic's Applied AI team, which members are able to book.

The mission argument is broader. Anthropic says it believes "the benefits of AI will reach most people through the companies that build on top of models, rather than through the models alone." From that belief it concludes that partnering closely with founders and developers is central to its mission.

The program was already operating when Anthropic set out these reasons. It had launched earlier in 2026, and its members had by then received Claude credits and tools, access to ecosystem news and product features, and a link to a community of builders. Anthropic reported that many fast-growing AI-native companies had joined, and it described the October expansion as opening the program to more.